**Short transcript directory names and a key for clearing selections in Claude Code**

Some hosts run Claude Code with a separate config directory for every session. When such a host wants a short name for the directory that holds a project's transcripts, it can set the optional environment variable `CLAUDE_CODE_PROJECT_DIR_NAME`. A different need, dismissing text selected inside the app with a keypress, including in the agents view, is met by binding a key to the action `selection:clear`. Both options were added in Claude Code 2.1.234.